**Viewing and editing plugin marketplaces from Rust**

An organization's plugin marketplaces come back as `Page<PluginMarketplace>` from `GET /v1/organizations/plugin_marketplaces`. For one marketplace, `/v1/organizations/plugin_marketplaces/{marketplace_id}` accepts a `GET` to read it and a `POST` to change it, each yielding `PluginMarketplace`. In Anthropic's Rust SDK these are `list(PluginMarketplaceListParams)`, `retrieve(PluginMarketplaceRetrieveParams)` and `update(PluginMarketplaceUpdateParams)` on `client.organization().plugin_marketplaces()`. Creating a marketplace or deleting one is not offered by that resource.

```rust
// params: PluginMarketplaceUpdateParams
client.organization().plugin_marketplaces().update(params).await
```